**Q: Our `tools` array comes out shuffled between calls. Should I sort it so Claude's earlier thinking blocks stay valid?**

Sorting isn't needed for that purpose. On Claude API models with preserved thinking (Claude Fable 5.1 and Claude Mythos 5.1 among them), a thinking block's signature records the tools in effect, and the check compares them as a set keyed by tool name. Sending `lookup_order` first in one request and last in the next is not an edit. The definitions themselves are still compared, though: appending today's date to the `lookup_order` description between requests does count as a change to the tools.